**Effects of Set Connector Request Block on members**

Set Connector Request Block, part of the beta Connectors API for Claude Enterprise organizations, has two effects when it blocks a directory connector. First, members of the organization can no longer ask for that connector. Second, every member who is waiting on it is denied, in the same way that the Deny Connector Request endpoint denies them. The `status` of the Connector Request for that connector makes no difference: the block is set whatever that value is. The path is `POST /v1/organizations/connector_request_blocks/{directory_connector_id}`.